**How key values show up when listing API keys**

A shortened string like `"sk-ant-api03-R2D...igAA"` is all that the example response of `GET /v1/organizations/api_keys` shows of a key's value. It consists of the opening characters, an ellipsis and the closing characters, and no other field in that example carries the full key. In the Claude API's List API Keys example, the field holding this abbreviation is `partial_key_hint`.